**Q: I send images with `"oversized_image": "error"`. With backup models in play, which model's size limit am I held to?**

With a `fallbacks` list in server-side fallback (beta, Claude API), you're held to all of them. Images marked `"oversized_image": "error"` are checked up front against every listed model. If the check fails, the target size given in the error fits all of those models, so a single resize to that target is enough.

Default routing, which you get with `"fallbacks": "default"` under `server-side-fallback-2026-07-01`, handles it differently. A model that would resize the image is dropped from consideration as a fallback.